A developer's coding agent sets up test environments for a mobile game studio. Midway through a run, it reaches a package install and seems to hang without an error.

The call is waiting for approval. Claude Managed Agents (beta) checks each tool call against a permission policy, and a call evaluates to `ask` in two cases: the policy is `always_ask`, or the policy is `auto` and the server reaches no determination. The session emits an `agent.tool_use`, `agent.mcp_tool_use` or `agent.custom_tool_use` event with `evaluated_permission` set to `"ask"`. The paused `bash` call under `always_ask` looks like this:

```json
{
  "type": "agent.tool_use",
  "id": "sevt_01def...",
  "name": "bash",
  "input": {
    "command": "pip install -r requirements.txt"
  },
  "evaluated_permission": "ask",
  "evaluation": {
    "type": "always_ask"
  },
  "processed_at": "2026-03-25T14:01:45Z"
}
```

The studio's client should watch all three event types for `"ask"` and answer with a `user.tool_confirmation` event.